Claude Code users on Bedrock gained a new credential option on December 10, 2025: their AWS Management Console credentials. Claude Code version 2.0.64 added this support for credentials that come from the following command, and it listed the change among its Bedrock-specific additions:

```
aws login
```